Code that manages workspaces, pulls usage or cost data, or reads rate limits on Claude Models on Google Cloud (Anthropic managed) should leave the workspace out of the base URL that it calls. The same holds for requests to the Activity Feed and to the beta Safety Cases API. When configuring a client for any of these administration and compliance calls, point it at the base URL without the workspace.